**Finding workspaces created by a Claude Code sign-in**

Some workspaces come into being automatically when someone signs in to Claude Code. An administrator can tell these apart in the Claude Compliance API by requesting the creation activities:

```
GET /v1/compliance/activities?activity_types[]=platform_workspace_created
```

Each automatically created workspace shows `claude_code_sign_in` in the activity's optional `source` field. A workspace made in any other way leaves `source` out. Besides `claude_code_sign_in`, the schema names one more string value for the field, `unspecified`, and it permits null.